**A `query` field in place of a `pattern` field**

If a tool search call in a Claude API response carries `query` in its input, Claude is searching the tool catalog in natural language, and the text cannot exceed 500 characters. The other variant, regex, fills `pattern` instead. To get the natural language behavior from Claude 4.5 or a later model, a developer picks the BM25 variant of the tool search tool by including this entry among the request's `tools`:

```json
{
  "type": "tool_search_tool_bm25_20251119",
  "name": "tool_search_tool_bm25"
}
```